Rigorous compliance is demanded of life sciences organizations that adopt AI, and frameworks like GxP, 21 CFR Part 11, FDA guidance, and the EU AI Act are where that demand comes from. Those four are the examples Anthropic lists when explaining the industry's gap between AI appetite and readiness in its Enterprise AI Transformation Guide for Life Sciences.